The agent runtime makes the final decision in MCP Events, the Model Context Protocol's Beta extension for upstream events. Once an event has been delivered, the client SDK hands it to the runtime. The runtime then chooses how to react. Starting a new agent turn is one example of such a reaction, and the choice of response belongs to the runtime.